MCP tunnels can be left out of the design when self-hosted Claude Managed Agents uses internal tools. Your own server is the one that connects to Model Context Protocol (MCP) servers, and it does so from inside your network, contacting only hosts on its allowlist. Two situations call for MCP servers: tools that are reachable only from your network, and agents that need to read or update data in a service your team uses, an issue tracker for example.